`WorkloadIdentityCredentials`, imported from the `anthropic` Python SDK, authenticates a Claude API client through Workload Identity Federation. On Google Cloud it takes a function returning a Google identity token, plus the federation rule, organization, service account and workspace IDs. Pass it as `credentials`, then call `client.messages.create(...)` as usual.

```python
import os
import anthropic
import google.auth.transport.requests
import google.oauth2.id_token
from anthropic import WorkloadIdentityCredentials


def fetch_google_identity_token() -> str:
    request = google.auth.transport.requests.Request()
    return google.oauth2.id_token.fetch_id_token(request, "https://api.anthropic.com")


client = anthropic.Anthropic(
    credentials=WorkloadIdentityCredentials(
        identity_token_provider=fetch_google_identity_token,
        federation_rule_id=os.environ["ANTHROPIC_FEDERATION_RULE_ID"],
        organization_id=os.environ["ANTHROPIC_ORGANIZATION_ID"],
        service_account_id=os.environ["ANTHROPIC_SERVICE_ACCOUNT_ID"],
        workspace_id=os.environ.get("ANTHROPIC_WORKSPACE_ID"),
    ),
)
```